To see which permissions a Compliance Role has, a client of the Claude Compliance API adds `/permissions` to the path of that role and sends a GET request. The organization goes in `{org_uuid}` and the role goes in `{role_id}`:

```
GET /v1/compliance/organizations/{org_uuid}/roles/{role_id}/permissions
```

Anthropic's API reference calls this operation List Compliance Role Permissions.